`recording-change` is the Zoom Video SDK for Web event that fires when the cloud recording state changes. Its payload contains `state`, a `RecordingStatus`. The events reference in the partner-built Zoom plugin for Claude lists three statuses: `Recording` means a recording is in progress, `Paused` means the recording is paused, and `Stopped` means the recording has stopped.

```typescript
client.on('recording-change', (payload: {
  state: RecordingStatus;
}) => {});
```